`discoverability_enabled`, returned by the Compliance API's `GET /v1/compliance/organizations/{organization_id}/settings`, reports whether people can find the organization by their email domain and either join or ask to join. Its admin setting is "Discoverable", in the list of domains, and `discoverable_domains` lists the eligible domains. `invite_link_enabled` (admin setting "Invite link") reports whether people can join with an invite link. `join_request_auto_approval_enabled` (admin setting "New member approval") reports whether people can join without an admin's approval when a member invites them or when they find the organization.